The tax look-back report used by the `estate-and-tax-brief` skill, in Anthropic's Claude for Financial Advisors plugin, covers filed tax returns only. No such report exists for a trust, will or any other estate document, so the skill tells Claude not to request one against them. The tax part of the brief has a narrow job: it is context the advisor brings into the estate conversation, not a tax plan or a recommendation. Tax strategy is out of scope for the skill.